**A colleague told me Crunchbase MCP has 16 tools and that six of them are labelled "expert." Did she get that right?**

She did. Crunchbase MCP, Crunchbase's listing in the Claude marketplace, exposes 16 tools, which are the named operations available to an AI tool or agent, and every name begins with `cb_`. Six of them continue with `expert`:

- `cb_expert_build_search`
- `cb_expert_query_answer`
- `cb_expert_query_domain`
- `cb_expert_resolve_entity`
- `cb_expert_submit_feedback`
- `cb_expert_submit_search_feedback`

Two of these six have `query` in the name and two have `feedback`, so check the full identifier when you refer to one. The remaining ten tools carry other names under the same `cb_` prefix.